`content_block_delta` is the Claude API stream event that delivers content piece by piece. With extended thinking, where Claude reasons before it answers, this one event type carries both the reasoning and the answer, and `event.delta.type` separates them. A `thinking_delta` holds reasoning text in `event.delta.thinking`. A `text_delta` holds final-answer text in `event.delta.text`. This Anthropic Python SDK loop runs over a `stream` opened with `client.messages.stream` for Claude Sonnet 5.5.

```python
for event in stream:
    if event.type == "content_block_delta":
        if event.delta.type == "thinking_delta":
            print(event.delta.thinking, end="", flush=True)
        elif event.delta.type == "text_delta":
            print(event.delta.text, end="", flush=True)
```